A developer comparing Claude API request logs with charges may find declined requests that cost nothing. This matches a billing change from June 2, 2026: if Claude generated no output and the request was refused, there was no longer a charge for it. Claude Fable 5, released on June 9, 2026, launched with the same treatment for requests refused before output begins. In the logs, these requests are the ones with no generated output and this field in the response:

```
stop_reason: "refusal"
```